# Incident review: trimmed tool results on Claude Opus 5.6

**What happened.** A research agent built on the Claude API and Claude Opus 5.6 shortened old tool results in its stored transcript, then sent the whole transcript back, thinking blocks included. The next call failed with a 400: `Invalid signature in thinking block ... bound to a different conversation`.

**Cause.** The history had been edited and then replayed with thinking blocks. Claude Opus 5.6, Claude Sonnet 5.6, Claude Fable 5.2 and Claude Mythos 5.2 reject this on every account. Claude Opus 5.5, Claude Sonnet 5.5, Claude Haiku 5.5, Claude Fable 5.1 and Claude Mythos 5.1 reject it under preserved thinking.

**First repair attempt.** An engineer added `thinking.block_binding` and got another 400, `block_binding: Extra inputs are not permitted`. That field needs the `thinking-binding-controls-2026-08-01` beta header, which was missing. Where the controls beta is not offered, the field has to be removed and strip-and-retry used.

**Recovery.** Strip-and-retry normally deletes the thinking block named in the error and each thinking block after it, once, while text and tool calls stay. This transcript held mid-conversation `role: "system"` messages, so all thinking blocks had to go; two consecutive messages with the same role trigger the same wider rule. `prefix_mismatch_behavior: "drop_block"` was the other option. It works only with thinking on, and it cannot be combined with the `between_tools` mode of Claude Sonnet 5.5.

**Follow-up.** The transcript is now append-only. Server-side context editing and summary-only compaction replace the trimming code. New instructions arrive as `role: "system"` or tool-change messages, and turn-scoped `clear_at` reminders are never deleted.